**How SimpleSpanProcessor takes its exporter when logging Anthropic SDK spans**

*From memory I wrote `new SimpleSpanProcessor(new ConsoleSpanExporter())` to dump my Claude call spans in TypeScript. Is that the right shape with `@opentelemetry/sdk-trace`?*

Wrap the exporter in an options object. For console output of Anthropic TypeScript SDK spans, `SimpleSpanProcessor` receives `{ exporter: ... }`, and the processor goes into the `spanProcessors` array of `TracerProvider`:

```typescript
import { trace } from "@opentelemetry/api";
import {
  ConsoleSpanExporter,
  SimpleSpanProcessor,
  TracerProvider,
} from "@opentelemetry/sdk-trace";

const provider = new TracerProvider({
  spanProcessors: [new SimpleSpanProcessor({ exporter: new ConsoleSpanExporter() })],
});
trace.setGlobalTracerProvider(provider);
```

With this provider, each span prints to the console. Run the registration ahead of the first SDK call that should be traced.